# Why the `claude_code` preset misses the prompt cache across machines

The Claude Agent SDK offers `claude_code` as a system prompt preset. It is the prompt that the Claude Code CLI uses, and an optional `append` string adds your own instructions after it. Two sessions with the same preset and the same `append` text look identical, yet by default they cannot share a prompt cache entry when their auto memory locations differ.

The cause is one per-user value. The preset writes the location of the auto memory directory into the system prompt, and it places that location ahead of the `append` text. Unless configured otherwise, the location is an absolute path under `~/.claude/projects/` whose name comes from the repository's path on disk. Another user, another machine, or a second checkout of the same repository produces a different path, and therefore a different system prompt.

Several things that vary between sessions are not part of the problem. CLAUDE.md content, the working directory, the platform, the shell and the OS version have no effect on the system prompt cache, because Claude Code delivers them in the conversation instead of the system prompt.

One field on the preset object removes the difference:

| SDK language | Setting |
| :- | :- |
| TypeScript | `excludeDynamicSections: true` |
| Python | `"exclude_dynamic_sections": True` |

With the field set, the per-user context travels in the first user message. The system prompt then holds only the static preset and the `append` text, so identical configurations share a cache entry across users and machines. The field needs `@anthropic-ai/claude-agent-sdk` v0.2.98 or later in TypeScript, or `claude-agent-sdk` v0.1.58 or later in Python, and the SDK ignores it for custom prompts.